**How is the Electron Meeting SDK module map in the Zoom plugin for Claude organized?**

It uses four groups. The module map is a reference file in the partner-built Zoom plugin for Claude, kept in the GitHub repository anthropics/knowledge-work-plugins at `partner-built/zoom-plugin/skills/meeting-sdk/electron/references/module-map.md`. It sorts the reference files for the Zoom Electron SDK modules under these headings, in this order:

1. Bootstrap and auth, with three files
2. Core meeting controls, with six files
3. Settings, with five files
4. Advanced/optional, with six files

Every entry is a Markdown file name, such as `module-zoom_auth.md` under Bootstrap and auth or `module-zoom_rawdata.md` under Advanced/optional.